**`AllowedCallers []string`, `InputExamples []map[string]any`**

These are the Go types of two fields on `anthropic.ToolParam`, the custom tool definition for the Claude API. `AllowedCallers` serves programmatic tool calling and holds strings such as `"code_execution_20260120"`; a tool that sets it is declared beside `CodeExecutionTool20260120Param`. `InputExamples` holds sample inputs, one map per example. A single tool definition may fill in both, and neither is beta.

```go
{OfTool: &anthropic.ToolParam{
    Name:           "lookup_order",
    InputSchema:    anthropic.ToolInputSchemaParam{Properties: map[string]any{"order_id": map[string]any{"type": "string"}}, Required: []string{"order_id"}},
    AllowedCallers: []string{"code_execution_20260120"},
    InputExamples:  []map[string]any{{"order_id": "A-1001"}},
}},
```